Twenty lines of cursor bookkeeping sit in a chess-coaching platform's Python export script, and a near copy lives in its TypeScript web server. Both exist only to collect all Claude Managed Agents sessions across pages.

Neither is needed. In the Claude Python and TypeScript SDKs, iterating over the list call follows the `next_page` cursor automatically. With `client` as the SDK client, each loop below walks through every session in the beta Sessions API.

Python:

```python
for session in client.beta.sessions.list():
    print(session)
```

TypeScript:

```typescript
for await (const session of client.beta.sessions.list()) {
  console.log(session);
}
```

The TypeScript version uses `for await`, while Python uses a plain `for`. The iteration moves forward only, which suits an export that reads everything once.